**Growing a Claude application to thousands of tools**

A developer whose Claude application has outgrown a few dozen tools needs a way to surface only the ones that matter for the current task. Semantic embeddings can do this job: they let the application match tools to a task by meaning and discover them dynamically, which makes libraries of thousands of tools workable. A worked Python example of the technique appeared in the Claude Cookbook on November 24, 2025, under the title "Tool search with embeddings".